The server runs on Priya's laptop, but when a teammate at the travel agency clones it, a library is missing and he cannot find which file starts the program. Priya wants to know what a correctly set-up project should contain.

Her project is an MCP (Model Context Protocol) server that depends on v1 of the TypeScript SDK, the case covered by the Node/TypeScript guide in the mcp-builder skill of Anthropic's anthropics/skills repository. Three project configuration items on its quality checklist match her teammate's trouble. First, package.json must include all necessary dependencies. Second, the build script must produce working JavaScript in the dist/ directory. Third, the main entry point must be configured as dist/index.js. The guide says always to build the TypeScript code before running it:

```bash
# Build the project
npm run build

# Run the server
npm start
```